The feature was finished, but the agent kept going. A developer building a library's room-booking system watches Claude Sonnet 5.5 complete a requested change and then re-inspect its work in further passes nobody asked for. She writes a timer that kills the run after a fixed wait.

She had set effort to `max`. Effort is the Claude API parameter governing how much the model thinks, calls tools and verifies itself. At `xhigh` and `max`, Claude Sonnet 5.5 can start its own rounds of review after finishing a task, which takes more time and tokens.

A prompt addresses this better than a timer. Anthropic's Prompting Claude Sonnet 5.5 guide includes a prompt under the heading "Thoroughness at `xhigh` and `max` effort". She copies that prompt into her system prompt, where it serves to keep the extra work on the task itself.